**I'm new to this. Could someone show me a full, minimal example of sending Claude a message over AWS Bedrock from JavaScript?**

With the Anthropic SDK for AWS Bedrock (`@anthropic-ai/bedrock-sdk`), you create an `AnthropicBedrock` client and call `client.messages.create`, passing a `model`, a `messages` array and `max_tokens`:

```js
import { AnthropicBedrock } from '@anthropic-ai/bedrock-sdk';

const client = new AnthropicBedrock();

async function main() {
  const message = await client.messages.create({
    model: 'global.anthropic.claude-sonnet-5-6',
    messages: [{ role: 'user', content: 'Hello!' }],
    max_tokens: 1024,
  });
  console.log(message);
}

main();
```

Each entry in `messages` has a `role` and `content`. The example assumes AWS credentials that the AWS Node SDK recognises, typically a shared `~/.aws/credentials` file or the `AWS_ACCESS_KEY_ID` and `AWS_SECRET_ACCESS_KEY` environment variables.